**Q: Rollout order for a Claude Tag data agent in Slack?**

Anthropic's data team, in its August 13, 2026 article, says the order is important and recommends five steps:

1. Permissions first.
2. Distribution second.
3. Telemetry from day one.
4. A knowledge index when you can, wired in as soon as the data path is stable. The warehouse answers what happened, while internal docs and incident feeds answer why.
5. Analytics skills last. Create the data-access skill first, then let real questions show which analyst skills (forecasting, cohorts, funnels) your co-workers need.

The team adds that if the accuracy work from its earlier post is already done, the Slack deployment is mostly plumbing.